Which Claude surface used an organization's tokens? The Claude API can label usage as `claude_code`, `chat`, `cowork`, `chat_cowork_unified`, `claude_design`, `claude_in_chrome`, `office_agent` or `claude_meetings`, among other values. Claude Science appears as `science`, Claude Tag in Slack as `claude_tag`, and work that Claude Security runs for the organization as `cc_security_autopatch`. Usage that can't be tied to a known surface may show null, and some of it is labeled "other". These labels come from `group_by[]=product` on the beta endpoint `GET /v1/organizations/analytics/usage`.